# What a Claude Tag identity token says, and what it leaves out

Claude Tag authenticates to systems connected through Federated agent access with a signed JSON Web Token. Anthropic sends it to those connected destinations and to no others.

Seven claims cover issuer, subject, audience, timing and uniqueness: `iss`, `sub`, `aud`, `iat`, `nbf`, `exp` and `jti`. The subject has this form:

```text
wimse://identity.anthropic.com/org/<your organization ID>/agent/<agent ID>
```

Two further claims repeat its parts. `tenant` equals the `org/` segment and is your Claude organization ID, which is a different thing from a tenant ID at your cloud or identity provider. `agent_id` equals the `agent/` segment. A third claim, `profile_id`, begins with `capp_` and identifies the bundle the connection belongs to; it is informational.

The Slack claims are conditional. `slack_workspace_id` appears when the request came from a workspace your organization owns, with exceptions such as a channel shared with another workspace in your Enterprise Grid. `platform`, whose value is `slack`, is present whenever the workspace ID is. `slack_channel_id` needs the workspace ID plus one more condition: Claude is acting in a single channel rather than across a whole workspace. A destination can therefore learn your Slack workspace and channel IDs along with your organization and agent IDs. Since either Slack ID can be missing, a rule built on one should refuse tokens that lack it.

The token describes an agent and does not identify a human. No claim names the person behind the request, and `groups`, `roles` and `scope` are not included. Three names are reserved and never appear: `platform_user_id`, `actor_sub` and `account_id`. Rules should not rely on them. A claim that doesn't apply is left out of the token entirely and is never sent with an empty value.